**Cancel a Dream and Archive a Dream (Claude API beta)**

Cancel a Dream and Archive a Dream are Claude API beta endpoints that apply to different states of a dream, the asynchronous job that produces a reorganized version of a memory store from past sessions. Cancel a Dream stops one that is `pending` or `running`. Archive a Dream hides one that is `completed`, `failed` or `canceled` from the default list of dreams.

```
POST /v1/dreams/{dream_id}/cancel
POST /v1/dreams/{dream_id}/archive
```